An investment model needs the company's history, a set of public peers and a layout that the firm accepts. Claude Academy's example prompt, about the healthcare SaaS company MediTech Solutions, assigns each need to one Claude connector. Past revenue, EBITDA margins, customer metrics and growth rates come from Daloopa. Trading multiples, growth rates and margins of public sector peers, used to validate a 7.0x exit assumption, come from S&P Global. The layout is the private equity model format in the "IC Templates" (investment committee templates) folder, retrieved from Box.